**`getCallPath`, `getCallHistoryDetail`, `getCallLogDetails` and `getCallElement`**

These four operation IDs are the Zoom Phone API's GET calls for individual call records, all filed under the Call Logs tag in the Phone reference of the partner-built Zoom plugin in Anthropic's knowledge-work-plugins repository. `getCallPath` is summarized as "Get call history", `getCallHistoryDetail` as "Get call history detail", `getCallLogDetails` as "Get call log details" and `getCallElement` as "Get call element". Each takes a differently named path parameter.

```
GET /phone/call_history/{callHistoryUuid}        getCallPath
GET /phone/call_history_detail/{callHistoryId}   getCallHistoryDetail
GET /phone/call_logs/{callLogId}                 getCallLogDetails
GET /phone/call_element/{callElementId}          getCallElement
```